Omar's backend services call the Claude API with the ID `claude-opus-5-5`. Now he's writing a visionOS 27 app in Swift and wonders how to name the same model there without keeping his own table of strings and settings.

In `ClaudeForFoundationModels`, the beta package that brings Claude to Apple's Foundation Models framework, model identifiers are values of `ClaudeModel`. The package ships compiled-in constants that mirror API model IDs, so `.opus5_5` is `claude-opus-5-5`:

```swift
ClaudeLanguageModel(name: .opus5_5, auth: auth)
```

Here `auth` stands for the app's credential, such as `.appAttest(clientID: "clid_...")`. Each constant also carries that model's capabilities, meaning what it accepts in a request, so Omar doesn't have to declare them himself. New models ship as new constants in package releases, so a newer release of the package is where he finds one.